**How to Set Up the Starter Project for "Introduction to Model Context Protocol"**

Claude Academy's course on the Model Context Protocol (MCP) builds its lessons on one small project: a chatbot that runs on the command line and includes both an MCP client and an MCP server.

1. Download cli_project.zip from the Downloads section of the lesson on defining tools, extract it to a development directory, and open the folder in your editor. A finished version, cli_project_COMPLETE.zip, is available for checking your work.
2. Read the README, which holds the setup instructions.
3. Put your Anthropic API key in the `.env` file.
4. Install the dependencies. uv is the recommended tool, and pip also works. This step installs version 1 of the MCP Python SDK, which the project uses.
5. Open `mcp_server.py`, which already initializes the server.

If you build a project of your own instead, install `"mcp[cli]<2"`. In version 2 of the SDK, `FastMCP` is called `MCPServer`, and `from mcp.server.fastmcp import FastMCP` fails.

The server you then build manages documents. It holds them all in memory in a Python dictionary, with each document's ID as the key and its content as the value:

```python
docs = {
    "deposition.md": "This deposition covers the testimony of Angela Smith, P.E.",
    "spec.txt": "These specifications define the technical requirements for the equipment"
}
```

Two tools work on that dictionary, one for reading documents and one for editing them. Neither requires a handwritten JSON schema. You define each as a decorated Python function with type hints and field descriptions, and the official SDK produces the schema that Claude can understand.